**`sessions.create` in Claude Managed Agents wants an `environment_id`, and I don't have one. Where does it come from? I'm using TypeScript.**

It comes from an environment that you create beforehand. This call, on an `@anthropic-ai/sdk` client, makes a cloud environment with limited networking and sets both `allow_package_managers` and `allow_mcp_servers` to true:

```typescript
const environment = await client.beta.environments.create({
  name: "my-dev-env",
  config: {
    type: "cloud",
    networking: { type: "limited", allow_package_managers: true, allow_mcp_servers: true },
  },
});
console.log(environment.id); // env_...
```

The returned `environment.id` starts with `env_`. Pass it as `environment_id: environment.id` when you call `client.beta.sessions.create`. Note that `networking` is nested inside `config`, next to `type: "cloud"`.